**Questions and Answers on Designing Claude Skills**

A skill is a SKILL.md file of custom instructions for Claude, with a description that says when the skill should activate. These answers follow Anthropic's guide "How to create Skills," dated November 19, 2025.

**Why does my skill activate when it shouldn't?**
The guide traces inappropriate activation to descriptions that are overly generic.

**Why does it stay silent when I need it?**
Missed activations, the guide warns, come from use cases that the description leaves out.

**Can more than one skill be active at once?**
Yes. Several skills can activate at the same time, provided that they address different aspects of a complex task.

**If I split my skill into separate files, must each file be an either-or choice?**
No. The guide describes a "menu" approach, in which SKILL.md describes what is available and points to separate files by relative path. Those files need not stand for mutually exclusive paths. What matters is that the content is divided into reasonable chunks and that Claude is left to pick what the current task calls for.

**Is there a tool that helps with descriptions and structure?**
The skill-creator skill serves this purpose. It guides an author through creating a well-structured skill by asking clarifying questions, suggesting ways to improve the description and helping to format the instructions properly.

**Where is skill-creator available, and who benefits most?**
It is offered in two places: the Skills repository on GitHub and Claude.ai directly. The guide singles it out as particularly valuable for an author's first few skills.